**Switching the model in a Claude Tag thread**

A thread-level model switch in Claude Tag (Team and Enterprise plans) is a message posted in the Slack thread, in the user's own words, naming the model wanted:

```text
@Claude switch to Claude Opus 5.5 for the rest of this thread.
```

The change reaches that one thread and no other. New threads in the same channel are unaffected. Changing their starting model calls for setting a default model for the channel.